Claude Enterprise per-seat activation credits were announced in Anthropic's Claude changelog on June 2, 2026. The promotion gave $1,000 in usage credits to each eligible new user of Claude Code or Claude Cowork. It covered users on usage-based Claude Enterprise plans, and the amount was granted to each user individually, which is what "per-seat" refers to. Terms applied to the offer.